**Q: I matched a customer against Anthropic's EFS eligibility list last week, and a newer version has come out since. Marking them in the Claude Console now. Anything to watch for?**

Watch the **Eligibility list version** control. The Claude Console preselects the newest version of the list, so if your match used an older one, select that older version yourself.

Marking a customer for Enterprise Frontier Safeguards (EFS) in the Console is done as an Organization Admin, in one of two ways. For a new customer, follow **Add user profile** on the User profiles page at https://platform.claude.com/user-profiles. For a customer who already has a user profile, open it and turn on **EFS eligible**. A customer who buys API access from you needs a profile created with the API, since the Console can't set `access_type`.